**Code review: a two-level ticket router in Python that stops halfway**

The pull request replaces a single Claude API classification prompt with a hierarchy of classifiers. `PROMPTS` and `extract_intent` are the author's own helpers.

```python
import anthropic

client = anthropic.Anthropic()

def ask(prompt, ticket_contents):
    message = client.messages.create(
        model="claude-haiku-5-5",
        max_tokens=2048,
        output_config={"effort": "low"},
        messages=[{"role": "user", "content": f"{prompt}\n{ticket_contents}"}],
    )
    return extract_intent(message)

def route(ticket_contents):
    category = ask(PROMPTS["top"], ticket_contents)
    if category == "Billing Questions":
        return ask(PROMPTS["Billing Questions"], ticket_contents)
    return category
```

**The tree is sound.** A hierarchy begins by organizing intents (the categories of customer request) into a taxonomic tree. According to the description, the top prompt sorts tickets into "Technical Issues," "Billing Questions," and "General Inquiries," while the billing prompt picks Invoice Clarification, Payment Processing or Refund Requests.

**The cascade is incomplete.** The second step is creating classifiers at every level of the tree, so that routing cascades from broad category to specific intent. Only billing has a sub-classifier here. A ticket about a dropped connection comes back as "Technical Issues" and never reaches Network Connectivity. Give each category its own prompt and simplify:

```python
def route(ticket_contents):
    category = ask(PROMPTS["top"], ticket_contents)
    return ask(PROMPTS[category], ticket_contents)
```

**The evidence has no yardstick.** The description lists measured accuracy and cost per classification for the old and new versions but names no targets. A proper evaluation needs clearly established thresholds and benchmarks in addition to the measured values. Please add them, so that reviewers can tell impartially and at scale whether the hierarchy or the single prompt suits our requirements, and what still needs changing.